**What do I gain by dropping `thread` when the summary is missing?**

*Threshold compaction (beta) on my Claude API message thread produced `content: null`. A teammate says to send everything without `thread`. Is that better than it sounds?*

It's a supported fallback with two benefits. A full-conversation request without `thread` accepts `instructions` on the `compact_20260112` edit, while a thread takes that edit only with `pause_after_compaction` set to `true` and no `instructions`. It also keeps any async tool call that is still running, so the call's later results have a call to answer.

In one situation it's the option you should take: an async call is running and `stop_reason` is `"refusal"`. A resend might be refused again, and a thread started from your own summary would lose the call.